Message Batch processing time has no fixed value. It might reach 24 hours, although many batches complete sooner and most finish in under 1 hour. The actual duration on the Message Batches API depends on the size of the batch, current demand and the developer's own request volume. Completion is not certain either: a batch can expire without finishing within 24 hours.